Claude classifies complex, unstructured support ticket text on the basis of its content and context. Its language understanding allows accurate classification without depending on strict ontological structures, that is, rigid formal schemes of categories. Traditional machine learning models often struggle with unstructured data and require extensive feature engineering, so this kind of input is an indicator for using Claude in ticket routing.